A museum's administrator edits the tour-script add-on in claude.ai and saves it, yet the guides keep getting the old wording. The developer checks the inventory and sees that the edit was stored.

The new version may be waiting. When content scanning is on in a Claude Enterprise organization, an unpinned organization-owned plugin (one with `served_version_pinned` set to `false`) treats versions by origin. A version saved in claude.ai or stored by a Git synchronization might wait for its content scan: it is stored, and the served version does not change. Otherwise it is served at once.

The same wait can affect a member-owned plugin, and a pinned plugin when the version was saved in claude.ai.

Through the Plugins API, `GET /v1/organizations/plugins/{plugin_id}` shows the gap. While a version waits, `latest_version_id` (the newest version) differs from `served_version_id` (the version that the guides receive).